**Q: Which tools does Claude get once the AutoRFP.ai connector is added? I'd like the exact names.**

The AutoRFP.ai connector, which brings RFP (request for proposal), due diligence questionnaire and security questionnaire projects into Claude, provides seven tools. Its Claude marketplace listing names them as follows:

- `get_project`
- `list_content`
- `list_content_usage`
- `list_projects`
- `list_requirements`
- `list_tags`
- `search_content`

Five of the seven names begin with `list_`, covering content, content usage, projects, requirements and tags. The remaining two are `get_project` and `search_content`. Using the connector requires an AutoRFP.ai account.